# How to check a Zoom Video SDK Windows app up to an active session

These steps follow the first three checks of the preflight runbook in the partner-built Zoom plugin, found at `partner-built/zoom-plugin/skills/video-sdk/windows/RUNBOOK.md` in the anthropics/knowledge-work-plugins repository on GitHub. Run them before starting any deep debugging.

**Step 1: Make sure you are on the right Zoom surface.** Confirm that the app is a Video SDK custom session flow for Windows and that it is not a Meeting SDK integration. Then verify that session events, rather than meeting semantics, drive the UI and state. If the app runs on a wrapper platform, it also requires checks on JS/native bridge synchronization.

**Step 2: Account for credentials.** Three things need to be in place:

- The Video SDK app credentials, meaning the SDK Key and Secret, are stored server-side.
- The session JWT token is generated by the backend.
- The session fields `sessionName`, `userName` and role type are resolved before the join.

**Step 3: Read the code against the expected lifecycle.** The runbook's order has four stages. First, initialize the SDK client or context and register event listeners. Second, generate or fetch the session token from the backend. Third, join the session and establish media streams. Fourth, handle participant, media and control events while the session is active.

In this order, listener registration belongs to the first stage, ahead of both the token request and the join.